**How a language model learns patterns and learns to help**

Picking up patterns and responding helpfully to instructions are learned at different points in the training of a large language model such as Claude. The patterns come from exposure to billions of examples, in the stage called pre-training. The ability to take a person's instruction and follow it in a helpful way comes from the other stage, which is known as fine-tuning. Training consists of these two stages.